When a project is moving according to plan, faces no significant risk or blocker, and looks set to meet its commitments and deadlines, the status to report is Green (On Track). It should not be the color chosen by default; it is reserved for cases where things really are going well. This definition is one of three, alongside Yellow and Red, in the status reporting framework of the stakeholder-update skill in Anthropic's product-management plugin.